**Why estimating tokens from text misleads cost comparisons**

One prompt sent to two Claude models may be billed at two different token counts, even though the words are unchanged. An estimate made from the text itself misses that difference. The cause is the tokenizer, the component that breaks text into tokens, which is not shared by every model. To price a call correctly, take the real numbers model by model from the Messages API response, where they appear in the `usage` block:

```json
"usage": {
  "input_tokens": 780,
  "output_tokens": 41
}
```